**A FULL proof tail in order: `/math-proof:siege`**

In the math-proof plugin for Claude Code, the siege skill enters its proof tail when the round loop stops, whether through a CONCLUDE verdict, a TAIL verdict, or the end of round MAX_ROUNDS. DIR is the run directory. The FULL form of the tail, which skips no step, proceeds as follows.

1. **(e) Draft.** One `math-proof-judge` sub-agent receives the DRAFT BRIEF and writes DIR/proof.md. When R, the number of the last round whose wave of worker queries actually ran, is 0, the brief directs the judge to the summary and ledger. Should proof.md be missing afterwards, the judge gets a single further launch with this first paragraph: "DIR/proof.md was not written; write it now from the material named below." A second miss makes the run stop and report.
2. **(f) Refine.** Judge launches with the REFINE BRIEF follow.
3. **(g) Select.** One judge with the SELECT BRIEF produces as many as MAX_COMMIT files named DIR/r3_q{k}.md, together with exactly one DIR/r3_verify.md.
4. **(h) Commit wave.** All the r3_q files and r3_verify.md run as one wave, which has no screen step.
5. **(i) Finalize.** One judge with the FINALIZE BRIEF writes the final DIR/proof.md.
6. **Stand-alone check.** The session greps proof.md for references to run files: query names, `.answer.md` files, summary.md, ledger.md, notes.md, index.md and the like. A referee reads proof.md alone and cannot open those files. On any match, the finalize judge is launched once more to write every argument out in full inside proof.md, state.md gets the note "standalone-check: resent", and whatever that launch leaves is accepted without a second grep.